A Claude API request that streams its response and defines your own tools falls under a default rule. Streaming here covers `stream=True`, `client.messages.stream(...)` and the beta tool runner with streaming turned on. Provided the client can cope with invalid JSON, every user-defined tool in such a request should have input buffering disabled so that its arguments arrive as they are generated. The field that does this on each tool is:

```json
"eager_input_streaming": true
```